`--service-account-issuer` is the Kubernetes API server flag that must be configured before a self-managed cluster can use Claude Workload Identity Federation (WIF). Most distributions set it by default, and on kubeadm the typical value is `https://kubernetes.default.svc.cluster.local`. The cluster reports its OIDC issuer URL in its discovery document, which this command reads:

```bash
kubectl get --raw /.well-known/openid-configuration | jq -r .issuer
```

Developers without direct access to the API server configuration can ask their platform team to confirm the value.